A developer who has been routed to a web video workflow, and who would rather use prebuilt React UI than build a fully custom Zoom Video SDK interface, needs reference material on the Zoom Video SDK UI Toolkit. The partner-built Zoom plugin in anthropics/knowledge-work-plugins supplies that material in a skill named `ui-toolkit/web`. Phrases such as "prebuilt video ui", "video conferencing ui", "zoom ui", "ui toolkit" and "uitoolkit" are among its triggers, and its frontmatter sets `user-invocable: false`.